**The `anthropic_beta` and `safeguards` body fields on InvokeModel**

The `anthropic_beta` body field is where a gateway asks Amazon Bedrock's InvokeModel API for the server-side classifier review of Claude Code's auto mode. This concerns a gateway that accepts the Anthropic Messages format and forwards to Amazon Bedrock. The gateway takes the values from the incoming `anthropic-beta` header that Amazon Bedrock accepts, the review's own value among them, and writes them into `anthropic_beta` as an array. The `safeguards` field has to remain in the request body as well.